**Which rules Remove Federation Rule Workspace can manage with an OAuth token**

The Remove Federation Rule Workspace endpoint of the Claude API (beta) disables a workload identity federation rule for a workspace, and what it can manage depends on the rule's `oauth_scope` value. With an OAuth token, the caller can manage rules whose `oauth_scope` is `workspace:developer` or `workspace:inference`. For a rule with any other scope, a Console session may be needed. The token itself must carry the `org:admin` scope.